A transformation lead at a hotel group has a long, unsorted list of open questions about an AI project, and no sense of which ones have to be answered now and which can wait until staff are using the tool every day.

The guide "Deploying AI from pilot to production", which Anthropic wrote with Accenture and introduced on September 14, 2026, organizes this kind of work by time. It sets out seven considerations to be settled in chronological order, spread across three stages: before the pilot begins, during the pilot phase, and in production. The transformation lead can sort her list against those three stages. Among the items the guide places before the pilot is a lightweight total cost of ownership model, so cost estimation belongs near the top of her list.